An IT administrator at an insurance brokerage keeps an inventory of what each add-on lets Claude do. The licensed agents have asked for one that quotes MGT small-business commercial insurance, and he needs the exact names of its actions for his records.

The add-on is the MGT Quoting plugin in the Claude marketplace, and it provides eight tools:

- `appetite_check`
- `create_quote`
- `edit_quote`
- `get_product_create_schema`
- `get_quote_schema_catalog`
- `get_quoting_plan`
- `resolve_business_classification`
- `validate_quote`

He can compare these names with the listing's summary of the plugin: "Check appetite, classify the business, and create, edit, and validate quotes". His inventory can also record two limits that the listing states for MGT Quoting. Claude doesn't bind coverage or take payment, and every quote stays subject to MGT underwriting review.